**Seeing SDK and server-side activity in one trace**

A single trace can hold both what a Python application did and what the Claude API did on the server. On the application side, the Anthropic Python SDK produces spans for Managed Agents sessions, tool-runner loops, streams and Messages API requests, and those can be sent to an OTLP backend. The server-side spans join that trace once a Console destination is added. The tracing standard involved is OpenTelemetry, and CJ Avilla's October 2026 Claude Cookbook recipe, "Trace Claude API requests and Managed Agents sessions with OpenTelemetry," walks through the setup.